Claude Tag channel name patterns are written in lowercase, like Slack channel names, and support two wildcards. `*` matches any run of characters, and `?` matches exactly one character. The pattern `inc-*` matches every channel whose name starts with `inc-`, while `*-confidential-*` matches any name containing `-confidential-`. The **Blocked channel patterns** list and the **Auto-join channels** table each hold up to 50 patterns of up to 80 characters.